**Turn cut off, no token in the response. What are my options?**

With the Resumable Messages beta on the Claude API (header `resumption-2026-10-08`), an unfinished turn that lacks a usable resumption token leaves three routes:

1. **Retry** an earlier resuming request, using its token and its blocks, while that token is still unexpired.
2. **Start again** without a token and without the turn's blocks.
3. **Ask Claude to continue** by preparing the turn and then adding a `user` message after the complete blocks.

Check two things first. A full context window calls for shortening the conversation and starting again. And if the stop reason is `end_turn` or `tool_use`, those stops have their own separate steps, so use those.